Funding volume in a fintech banker's sector ran at three times the normal level this week. He asks whether the box with the total can be filled green or given a drop shadow to draw the eye.

The funding-digest skill in the S&P Global plugin allows neither. Each of the four stat cards, the large-number callouts in the top row, has an `F5F5F5` fill and a thin `D0D0D0` border, with no shadow and no color fill.

His week does qualify for one exception. When a stat is surprising or extreme, for example 3x normal volume or a record deal, a small colored dot or underline may be placed next to that single number. The other cards stay fully monochrome, and in an ordinary week all four do.